**Adding a plugin to a Slack channel that uses Claude Tag**

Members can add plugins to a channel themselves, provided an admin has not limited editing to admins. Open the channel's Configure page, using the **Configure** link in a Claude reply's footer or `@Claude !configure`, and go to **Tools and access**. The channel's current plugins are shown on a card named **Plugins**, and new ones are added in the same spot. The connections and allowed domains on that tab, by contrast, are only viewable.